Claude is able to use remote connectors, and one integration that depends on this ability is CMS Coverage. When a user asks Claude to look up a Medicare Part B policy such as a National Coverage Determination or a Local Coverage Determination in the CMS Medicare Coverage Database, the lookup rests on that remote connector capability, which is what the CMS Coverage integration relies upon to work.